The author of a comic-script assistant on Claude Fable 5.1 wants his test run to behave strictly: whenever the app has altered something it already sent, each request should react and say so. He has been hunting for an account-wide switch.

The Claude API's opt-in is per request. Preserved thinking ties every `thinking` block to the conversation that produced it, and the field `prefix_mismatch_behavior` under `thinking.block_binding` turns enforcement of that check on. It takes `"error"`, which fails the request, or `"drop_block"`, which loses the reasoning after the edit point. Set explicitly next to the beta header, it enforces the check for that request and adds the report to the response.

```http
POST /v1/messages
anthropic-beta: thinking-binding-controls-2026-08-01

{"thinking": {"type": "adaptive", "block_binding": {"prefix_mismatch_behavior": "error"}}, ...}
```

Every test request needs both parts. The header alone does not enforce anything, and the field alone is, today, a 400.